A technical writer keeps a style guide outside her project and reaches it through a symlink, a file that points to another file. After updating Claude Code, she types an @-mention for the link and the guide isn't attached.

Claude Code 2.1.354 changed @-mentions to leave out some symlinks that lead outside the project. To attach one, she adds a `Read` allow rule for the file that the link leads to, which here is the style guide itself.

A coworker on Windows has a related setup, with project files that point to a network share. The same version changed this on Windows: project agents, commands and `.mcp.json` files that link to a network share load once the folder is trusted.